A farm-equipment dealer's parts-lookup app is getting a cost review, and the developer fills in the plan from memory of a conference talk: which reasoning settings the Claude model takes, what happens without them, and what works on the company's cloud provider.

Memory is the wrong authority here. On Claude Platform, per-model defaults, parameter support and per-platform feature availability all change across releases. Four questions need a fresh lookup every time:

- Does this model accept `effort`?
- Which `effort` levels does it support?
- What happens when `thinking` or `effort` is omitted?
- Is the feature available on Bedrock, Vertex or Foundry?

The live Models API or Anthropic's current documentation supplies the answers. The developer should check each one for the exact model and platform that the app uses before sizing any saving, and should never assume that an earlier release's answer still holds.